A systems administrator at a software company keeps a short internal catalogue of everything connected to Claude. The finance team has asked to link their planning workspace, and for the catalogue entry she needs the exact names of the tools that come with the connection.

The finance team uses Pigment, so the relevant entry is the Pigment connector in the Claude marketplace, which lets users analyze data from their Pigment workspace without leaving Claude. Its listing shows three tools:

- `GetApplications`
- `FindAiMetrics`
- `QueryData`

She records those three names as written, each one a single word with internal capitals. For the description field she can use what the listing says the connector does overall: querying metrics, surfacing insights, generating forecasts and creating reports, with all requests respecting the user's existing permissions and access controls.